**Q: In Claude Managed Agents, how do I cap the number of web searches and restrict which sites get searched?**

You can do the second but not the first through the web search settings. In Managed Agents, domain lists and `user_location` go on the `web_search` entry of the agent toolset. The `max_uses` setting, which limits how many times the web search tool is used, is not available there. Managed Agents also lacks `citations` and `cache_control` for web search.

The Messages API arranges this differently. You add a `web_search` tool to the request's `tools`, and settings such as `max_uses`, domain lists and `user_location` all go on that tool. If a `max_uses` cap is essential to your design, the Messages API is the product that offers it.